Signing a Business Associate Agreement (BAA) with Anthropic doesn't let an organization that processes protected health information (PHI) unlock this feature on Claude Platform, where accepting the terms grants access solely to organizations that process no PHI. On Claude Models on Google Cloud (Google managed) and on Amazon Bedrock, holding a BAA means the feature isn't currently available at all. The feature in question is Enterprise Frontier Safeguards (EFS), which companies can offer to their Claude customers in beta.